**Should my hook refuse to spawn when it doesn't recognize the reason?**

*I planned a `case` statement on the spawn reason in my Claude Code `spawn-runner` hook, covering every known value and failing on anything else. That seems safest, right?*

Failing there is a mistake. In Claude Code self-hosted environments (public beta, Team and Enterprise plans), the `spawn-runner` hook that the orchestrator runs should start the runner whatever the reason is. Anthropic can add values, so any branch needs a default. The variable can also be unset, so read it as `"${CLAUDE_RUNNER_SPAWN_REASON:-}"`:

```bash
case "${CLAUDE_RUNNER_SPAWN_REASON:-}" in
  runner_lost) echo "previous runner was lost" >&2 ;;
  *) ;;
esac
# start the runner here in every case
```

`CLAUDE_RUNNER_SPAWN_REASON` needs Claude Code v2.1.318 or later on the orchestrator.